A new tech lead at a logistics company is setting up Claude Code for a repository that holds several services. He stares at an empty instructions file and wonders what deserves a permanent place there.

That file is CLAUDE.md. According to Anthropic's June 18, 2026 article on steering Claude Code, CLAUDE.md is for facts Claude should hold all the time. The article's examples are build commands, monorepo layout and team conventions.

The reason is how the file loads. A root CLAUDE.md loads at session start and stays in context for the entire session, and each line costs tokens whether or not the current task needs it. He should therefore write down how the project builds, where each service lives and which conventions the team follows. Multi-step procedures, such as a deployment runbook, go in skills under `.claude/skills/` instead.